`read:spend_limits`, `write:spend_limits` and `read:analytics` are the scopes involved when a Claude Enterprise workflow pairs the Spend Limits API with the cost endpoint of the Usage and Cost Analytics API. The first covers `GET` calls on the Spend Limits API, the second covers its `POST` and `DELETE` calls, and `read:analytics` is what the cost endpoint requires. These scopes can all sit on one Enterprise Admin API key. The organization's primary owner creates that key in claude.ai and selects its scopes at creation time.